**Q: I'm new to Asana's API and can't find a "comments" endpoint. How do I read a task's comments and post one of my own?**

Asana calls them stories. The endpoint reference in the asana-api skill, part of Anthropic's claude-tag-plugins repository, lists `GET /tasks/{task_gid}/stories` as the call that returns a task's comments and system activity, with offset pagination. Each story has a `type` of either `comment` or `system`, which tells the two apart.

To add a comment, send `POST /tasks/{task_gid}/stories` with `text` (plain) or `html_text` (rich) in the body's `data` object. A successful call returns `201`. Only comment stories can be created, so you cannot post system activity. Afterwards, `PUT /stories/{story_gid}` edits your own comment and `DELETE /stories/{story_gid}` deletes it.

```json
{"data": {"text": "Draft is ready for review."}}
```